An IT auditor at a regional logistics company is preparing a report and wants to see, in a single request, which security controls apply to the company's Claude organization and how each one is doing right now. She would like to pull this with a script so that she can repeat it later.

The Claude Compliance API has an endpoint for this purpose. It gets an organization's security controls together with their current results. The request uses the GET method, and the organization is named in the path:

```
GET /v1/compliance/organizations/{organization_id}/security_posture
```

She replaces `{organization_id}` with the identifier of the organization she is reviewing. What comes back covers both halves of her question: the controls themselves, and the result that each one currently has.